**Should the tool name be `list_issues` or something namespaced with the server, like `github` plus the tool?**

Write `list_issues`. In a Claude Managed Agents (beta) `mcp_toolset`, the `name` of each `configs` entry is the bare tool name as the Model Context Protocol (MCP) server reports it, with nothing added. The server is already identified one level up, by `mcp_server_name`:

```json
{
  "type": "mcp_toolset",
  "mcp_server_name": "github",
  "default_config": { "enabled": false },
  "configs": [{ "name": "list_issues", "enabled": true }]
}
```

Take the names from the server's own tool list. Here the toolset turns everything off by default and enables only the tool that the server calls `list_issues`.